**Anthropic Directory review: annotations and name length**

The Anthropic Directory applies pass/fail review criteria to MCP servers submitted to it, and the tool-design reference of the `build-mcp-server` skill (in the `mcp-server-dev` plugin) lists several of them. Every tool must include three annotations: `readOnlyHint`, `destructiveHint` and `title`. The reference says these determine auto-permissions in Claude. Tool names must be at most 64 characters long. These rules are stated for servers that will be submitted to the Directory, and the full list is at https://claude.com/docs/connectors/building/review-criteria.